A curl call to the Claude Messages API on Microsoft Foundry combines the Foundry URL, three headers, a time limit and a JSON body. `$ANTHROPIC_FOUNDRY_RESOURCE` is the Foundry resource and `$ANTHROPIC_FOUNDRY_API_KEY` is its key. The body sets `max_tokens`, the `messages` list and the model `claude-opus-5-5`.

```bash
curl https://$ANTHROPIC_FOUNDRY_RESOURCE.services.ai.azure.com/anthropic/v1/messages \
    -H 'Content-Type: application/json' \
    -H 'anthropic-version: 2026-10-21' \
    -H "api-key: $ANTHROPIC_FOUNDRY_API_KEY" \
    --max-time 600 \
    -d '{"max_tokens": 1024, "messages": [{"content": "Hello, world", "role": "user"}], "model": "claude-opus-5-5"}'
```